**Is there a curl one-liner to delete a batch on the Claude API?**

*I don't want to set up an SDK just to remove one batch. What's the raw curl command against api.anthropic.com?*

Set `MESSAGE_BATCH_ID` to the batch's ID and `ANTHROPIC_API_KEY` to your key, then run:

```bash
curl https://api.anthropic.com/v1/messages/batches/$MESSAGE_BATCH_ID \
    -X DELETE \
    -H 'anthropic-version: 2026-10-21' \
    -H "Authorization: Bearer $ANTHROPIC_API_KEY"
```

The batch ID sits at the end of the URL, `-X DELETE` sets the method, the `anthropic-version` header is `2026-10-21`, and the API key is passed as a bearer token in `Authorization`. The Message Batch must have finished processing. If it's still in progress, cancel it before deleting.